Section 17 of GPLv3, "Interpretation of Sections 15 and 16", addresses cases where the warranty disclaimer (section 15) and the limitation of liability (section 16) cannot be given local legal effect according to their terms. Reviewing courts shall then apply the local law that most closely approximates an absolute waiver of all civil liability in connection with the program. The exception is a warranty or assumption of liability that accompanies a copy of the program in return for a fee. THIRD_PARTY_NOTICES.md in anthropics/skills carries this text.